**Q: My understanding is that asset-comps keeps things light for early-stage competitors and doesn't chase efficacy numbers for them. Is that right?**

Yes. In the asset-comps skill from Anthropic's anthropics/life-sciences repository, the Research phase collects two things for every competitor regardless of threat level: a detailed mechanism of action, and the development stage and timeline. For early-stage competitors, which sit at threat Levels 3–4, it adds only mechanism differentiation and a key differentiator if one is notable. Trial efficacy numbers, safety incidence rates and dosing appear in the requirements for Level 1–2 competitors (marketed and late-stage) and for the subject asset being compared, not in the Level 3–4 list.